A landscape designer is sketching a garden with an assistant when the nursery's plant-inventory service goes offline. The app's developer had planned a timer that tears down the conversation and starts a fresh one every minute until the service returns.

That loop is unnecessary on Claude Managed Agents (beta). If a Model Context Protocol (MCP) server, the external tool service the agent calls, is unreachable or rejects the supplied credential, the session still starts and remains interactive. It reports the problem in a `session.error` event, and the connection is retried on the next transition from `session.status_idle` to `session.status_running`.

How to react is the developer's decision, with three options: block further interaction, trigger a credential rotation, or let the session continue without that server's tools. For a design chat he picks the third and shows a note that plant availability is missing. For a rejected token he would rotate the credential.